# Questions about which marketplaces Claude Code has registered

**What is a marketplace, and how do I see the ones I have?**
It is a catalog from which Claude Code installs plugins, added from a git repository, a URL, or a local path. Add one with `/plugin marketplace add <source>` in a session or `claude plugin marketplace add <source>` in the shell. Once an add succeeds, `/plugin marketplace list` shows it.

**Do I need to add the official marketplace myself?**
Usually not. The first time you start an interactive terminal session, Claude Code normally registers `claude-plugins-official` on its own.

**Why is it missing on my machine, then?**
If you have used Claude Code only through the VS Code extension, the automatic registration hasn't run yet. Claude Code also skips or defers it when a policy blocks the source, when `CLAUDE_CODE_DISABLE_OFFICIAL_MARKETPLACE_AUTOINSTALL` is set, or while a failed attempt is waiting to retry. You can add the marketplace yourself:

```text
/plugin marketplace add anthropics/claude-plugins-official
```

**I didn't run an install. Why do I see `Marketplace "claude-plugins-official" not found` in the `/plugin` panel?**
The panel's **Errors** tab lists load failures. The message lands there when your settings list a plugin that names a marketplace you haven't added.

**I added a marketplace, yet `/plugin install` still says `Marketplace "<name>" not found`. What now?**
Check the spelling. Run `/plugin marketplace list` and compare the name it prints with the name after `@` in your `/plugin install <plugin>@<name>` line.